**Decision guide: which Claude service on Google Cloud do you have?**

Google Cloud sells Claude in two forms, and each has its own setup. On Claude Models on Google Cloud (Google managed), Google operates the models as part of Agent Platform, formerly Vertex AI. On the Anthropic managed service, the operator of the Claude API is Anthropic. Work out which is yours before following any setup steps, using something you already have.

**If you can open the Google Cloud console:** Look in Model Garden, the area of the console that gives every model its own card. Claude models in Model Garden indicate Google managed. The other service is the option labeled Anthropic managed.

**If you have code that calls Claude:** Read the name of the SDK client. A name containing Vertex, such as `AnthropicVertex`, means Google managed. A name containing GoogleCloud means Anthropic managed.

**If you can see request URLs:** Google managed requests point at an Agent Platform host, and their path includes this pattern:

```
.../publishers/anthropic/models/{model}
```

**If your calls go to `api.anthropic.com` with an API key:** You are on neither Google Cloud service.

| What you found | Service |
|---|---|
| Claude models in Model Garden | Google managed |
| Console option labeled Anthropic managed | Anthropic managed |
| Client name contains Vertex | Google managed |
| Client name contains GoogleCloud | Anthropic managed |
| Agent Platform host, path with `publishers/anthropic/models` | Google managed |
| `api.anthropic.com` plus an API key | Neither |

Anthropic managed has separate setup documentation, so follow that in place of the Google managed steps.